# Decision guide: should this agent move to the Claude Batch API?

The Batch API defers Claude API requests to an asynchronous queue, and it requires each request to be independent and single-shot. Four questions decide whether an agent belongs there.

**Is anyone waiting on the response?** A synchronous chat cannot absorb the 24-hour window, so it stays interactive.

**Can the inputs be fetched up front?** A tool loop becomes batchable by pre-fetching every record it could ask for, inlining them into one user message per task, attaching only the tools that record a final decision, and placing a `cache_control: {"type": "ephemeral"}` breakpoint on the shared system block. A task whose next fetch depends on the previous result cannot be flattened this way.

**Does the pass rate survive flattening?** Removing the loop can change how the model reasons. In the Claude Cookbook guide "Cost Optimization on the Claude API" (August 9, 2026), a batched claim adjudicator on Sonnet at medium effort ran at roughly half the interactive cost but scored 9/10 instead of 10/10. The dropped claim had a fraud record that read clean at first glance and carried a note that the score needed recomputing.

**Can the budget tolerate variable caching?** Batched requests run concurrently, so cache hits are best effort. The guide's two batch trials cost $0.0060 per task when later requests read the shared prefix and $0.0194 when most of them rewrote it.

Because its bar was a 100% pass rate, the guide kept the interactive loop. Its Pareto-optimal configuration, the cheapest one that met the bar, was Sonnet at medium effort with an explicit cache breakpoint, a 13x reduction from the unoptimized Opus High baseline. Its eval had only ten claims, and it recommends around fifty cases and at least five trials per configuration before a production decision.